**Q: Our Claude for Microsoft 365 add-in sends inference through our own gateway, so I figured it never talks to Anthropic. Then I saw traffic to `pivot.claude.ai` and `claude.ai`. What's going on?**

A: That traffic is expected. Even when inference runs through your organization's own infrastructure, the add-in contacts `pivot.claude.ai` to load its interface and `claude.ai/api/` to evaluate feature flags. These connections send operational telemetry, such as which features are used, performance timings and error rates, so Anthropic can maintain and improve the add-in. They do not transmit your prompts or Claude's responses.

If your organization manages the add-in from the Enterprise Admin Console, the same connections also carry account details for its members. What your gateway or cloud provider logs is a separate matter that your IT team can answer.